**Flexport plugin: shipment and user tools**

Flexport's plugin in the Claude marketplace lists two tools named for shipments, `browse_shipments` and `track_shipment`. They match the listing's statement that the plugin helps users track and browse shipments. A further tool, `list_active_company_users`, appears in the same list. These three are the only ones among the 16 whose names begin with neither `network_search_` nor `rates_`.